**Worked example: an engineer's requests to Claude with the Harness plugin**

Suppose an engineer's team runs its applications on Harness Platform. She opens claude.com/marketplace/plugins/harness, the Claude marketplace page for the Harness plugin, where the tagline is "Build, Ship and Secure your apps on Harness Platform," and follows the "Add to Claude" link.

During the day she makes four requests, each of a kind that the plugin's marketplace listing says Claude can handle:

1. In the morning she asks Claude to ship a build.
2. A deployment fails, so she asks Claude to trace the failure.
3. Later she asks Claude to toggle a feature flag, a switch that turns a feature on or off.
4. Before finishing, she asks Claude to check cloud costs.

By the listing's account, Claude acts directly on Harness for requests like these, and no tab switching is required of her.

The plugin provides 11 tools, every one named with the prefix `harness_`:

```
harness_list
harness_get
harness_create
harness_update
harness_delete
harness_execute
harness_search
harness_diagnose
harness_describe
harness_status
harness_schema
```

The listing gives these tools by name only and does not say which tool serves which request. The engineer's four requests in this example are phrased as tasks in ordinary conversation, matching the way the listing presents the plugin's use: asking Claude for a build, a trace, a flag change or a cost check.